How can a Claude Enterprise team learn what its AI security server would deny before any member is affected? Inference hooks, which collect that server's allow or deny verdicts, can run against real traffic with denials ignored. The server sees the same checked content and gives the same verdicts as under enforcement, yet requests it denies still reach the model, as do requests sent while it is unreachable. The team adjusts its policy from what it observes and enforces later. This state is shadow mode. It isn't entirely free of refusals, because a few files are refused when **Check files** (beta) is on.